Every night, a cron job written by Mei, a research software engineer, copies all of a Bedrock agent's saved notes into a dated folder so that her lab can see what revisions exist. She would like to ask the API for the revisions and stop collecting copies.

In the Anthropic Go SDK, the beta method `client.Beta.Bedrock.MemoryStores.MemoryVersions.List` lists the memory versions of a Bedrock memory store, that is, the versions of the memories (entries) in it. The ID that it takes is the store's, not a memory's:

```go
// params is an anthropic.BetaBedrockMemoryStoreMemoryVersionListParams
page, err := client.Beta.Bedrock.MemoryStores.MemoryVersions.List(ctx, memoryStoreID, params)
```

It calls `GET /v1/memory_stores/{memory_store_id}/memory_versions`. Results are cursor-paginated, so Mei gets a page of them: the return type is `(*pagination.PageCursor[anthropic.BetaManagedAgentsBedrockMemoryVersion], error)`.